**Q: I attach the beta header only when a request sets `fallbacks`. Is that the right condition?**

It's too narrow. The Claude API accepts a `fallback` content block only on requests that use a `server-side-fallback` beta, and that holds whether or not `fallbacks` is set. The block appears in an assistant turn when one model declined and another took over, and you keep it in place when you send the turn back.

Attach the beta header, `server-side-fallback-2026-07-01`, in either case: the request sets `fallbacks`, or its messages contain a `fallback` block from an earlier turn. Stripping the block to avoid the header is risky, since a request that sends thinking from both sides of it is rejected when it's missing.